Syracuse University spent more than a year evaluating multiple AI providers before it chose Claude, according to Anthropic's case study, and model quality accounted for only part of the decision. Chief Digital Officer Jeff Rubin pointed to Anthropic's ethical side, safety and values, which he said align with what the university wants to do within higher education. He also said that from the beginning Anthropic looked at Syracuse "as a partner, not a standard vendor relationship."